**Q: My export has the instrument's make, model, serial number and firmware in the header. Where do those go in ASM according to the instrument-data-to-allotrope skill?**

They all go in `device-system-document`. The Field Classification Guide in the instrument-data-to-allotrope skill (Anthropic's bio-research plugin) gives this rule for the Allotrope Simple Model (ASM): a value that describes the physical instrument and doesn't change between runs belongs there. The guide's mappings are:

- Instrument name goes in `model-number`, such as "Vi-CELL BLU" or "NanoDrop One".
- Serial number goes in `equipment-serial-number`, such as "VCB-12345".
- Manufacturer goes in `product-manufacturer`, such as "Thermo Fisher".
- Firmware version goes in `firmware-version`, such as "v2.1.3".
- Device ID goes in `device-identifier`, such as "Instrument_01".
- Brand goes in `brand-name`, such as "Beckman Coulter".